**Reading a `user_profile_already_linked` refusal**

`user_profile_already_linked` means that the Claude organization a customer selected during approval is already linked to a different user profile of the developer's. A user profile is the developer's record for a customer. In Linked billing, the beta that charges Claude API requests to a customer's organization, each organization can link to only one of the developer's profiles within an app, so the approval is refused and the error is reported under this name.